**We run Claude on more than one platform. Does the key-revoked alert reach the same people everywhere?**

I'm writing down who should watch their inbox, and I'd assumed it's always whoever manages keys.

**Answer:** The recipient depends on the platform. When a customer-managed key (CMEK), the key you hold in your own key management service and attach to a workspace, is revoked or disabled:

- **Claude Platform:** Anthropic usually emails the members of your organization who can manage encryption keys.
- **Claude Models on Google Cloud (Anthropic managed) and Claude Platform on AWS:** Anthropic instead usually emails the person who completed your organization's setup.

The word "usually" applies to both cases. You get CMEK through Enterprise Frontier Safeguards (beta) or Enterprise Data Controls.